To bring an attendee into a Zoom meeting from an iOS app, the join call comes third, not first. Before it, the app obtains a short-lived signature from the backend, then initializes and authenticates the Meeting SDK and confirms callback success. The join call itself carries the meeting number, passcode and display name, and afterwards the app watches meeting status along with user/video delegate events. This order is the "Join (attendee)" flow of the iOS Join/Start Pattern in the Zoom plugin for Claude (anthropics/knowledge-work-plugins).